A freelance developer typed a long rant about a library into Claude Code, thought better of it, and stepped the conversation back to before that message. The rant is off the screen, and he assumes it has been erased.

Rewinding in Claude Code, done with `/rewind`, moves the conversation back without deleting the stored messages. The messages he rewound past stay in the session's transcript until the retention sweep, Claude Code's cleanup of old session data, deletes that transcript. His prompts also stay in his prompt history.

If he wants them gone, he runs this in his shell:

```
claude purge
```

The command reaches well beyond one message. It deletes the project's transcripts, prompt history, and related state.